**I figured Claude Desktop would combine our HKLM baseline with per-user HKCU settings, but the HKCU ones do nothing. There's barely anything in HKLM, just one blank value. Why?**

Claude Desktop on Windows doesn't merge the two hives. As soon as machine policy is present, `HKCU\SOFTWARE\Policies\Claude` is ignored entirely, and your blank value can be enough to trigger that. Machine policy counts as present when any `REG_SZ`, `REG_EXPAND_SZ`, or `REG_DWORD` value sits directly under `HKLM\SOFTWARE\Policies\Claude`. An empty string counts, and so does the key's unnamed default value when it is set. Either move everything into `HKLM`, or keep the `HKLM` key empty and deliver the profiles through user policy.